# Practice problems: what can this token do?

In the Anthropic Terraform provider, a service account is nothing more than an identity. Its abilities come from its workspace memberships and from the federation rules that target it. A token issued through Workload Identity Federation gets only what the rule's `oauth_scope` and the account's `organization_role` both allow. All problems concern the Claude API.

**Problem 1.** A service account omits `organization_role` and has this membership. Its rule sets `oauth_scope = "workspace:developer"`. Can the workflow create a second workspace?

```hcl
resource "anthropic_workspace_service_account" "ci" {
  workspace_id       = anthropic_workspace.research.id
  service_account_id = anthropic_service_account.ci.id
  workspace_role     = "workspace_developer"
}
```

*Answer.* No. A workspace is an organization resource, and this scope reaches only resources inside the workspace. Note the two spellings: the membership role has an underscore and the rule scope has a colon.

**Problem 2.** The same account is now targeted by a rule that grants `org:admin`. Is that sufficient for organization resources?

*Answer.* No. `organization_role` is optional and defaults to `developer`, which falls short. The account's role must be `admin`. The `org:admin` rule itself is created in the Claude Console, and the documented permissions and constraints still limit what the profile can manage.

**Problem 3.** A configuration contains only a workspace, a service account, its membership, an issuer and a rule. Does it need an aliased provider block?

*Answer.* No. These are all organization resources, so an admin signs in with `ant auth login --profile admin --scope org:admin` and applies them through the default block. An alias becomes necessary only when the configuration also manages Managed Agents resources in a workspace that already exists.